**Can $2 go to one thread and $8 to another?**

Splitting a $10 allowance among the threads of a Claude Managed Agents (beta) multiagent session is not possible, since no per-thread cap exists. Take a thread served by `claude-opus-5-5` working beside one served by `claude-haiku-5-5`. The first is priced at the list rates of `claude-opus-5-5` and the second at those of `claude-haiku-5-5`, but both costs count against the same $10. That single limit shared by every thread is the session budget, set through the `budget` field when the session is created.